**Credentials in a Claude Tag bundle**

A credential in a Claude Tag bundle lets Claude call a service while never seeing the secret. Agent Proxy is the component that adds the credential to Claude's requests, and it does so for the hosts that you list. Organizations on a Claude Enterprise plan can add credentials through the Claude Tag API, which is in beta. Anyone who can work with Claude where the bundle applies can have Claude use the credential, so the secret should carry only the access that Claude needs.